# Code review: a handler for Read tool results

A teammate using the Claude Agent SDK for Python submitted this helper, which receives the output dict of the `Read` tool.

```python
def summarize(output):
    return output["file"]["content"]
```

**Comment 1: branch on `type`.** The shape depends on what Claude read. The `type` key is `"text"`, `"image"`, `"notebook"`, `"pdf"` or `"parts"`, and versions before Claude Code v2.1.317 also had `"file_unchanged"`. Only the text shape has `content`.

**Comment 2: text can be partial.** The `file` object has `filePath`, `content`, `numLines`, `startLine` and `totalLines`. When a whole-file read exceeds the token cap, `truncatedByTokenCap` is present and True, and `content` is just the first page.

**Comment 3: notebooks and PDFs differ.** A notebook returns `filePath` and `cells`. A `"pdf"` result returns `filePath`, `base64` and `originalSize` in bytes. A `"parts"` result is a PDF whose pages were extracted as images: it has `filePath`, `originalSize`, `count` and `outputDir`, plus an optional top-level `firstPage` (the document page number of the first extracted page). Take the page images from the `ToolResultBlock` content.

**Comment 4: older versions skipped repeats.** Before v2.1.317, a file unchanged since Claude's last read in the session came back as `"file_unchanged"` with only `file.filePath`. Its `source` was `"seeded"` when the earlier copy was a CLAUDE.md or memory file loaded at startup instead of a Read call.

```python
def summarize(output):
    kind, f = output["type"], output["file"]
    if kind == "text":
        note = " (first page)" if f.get("truncatedByTokenCap") else ""
        return f"{f['numLines']} of {f['totalLines']} lines{note}"
    if kind == "notebook":
        return f"{len(f['cells'])} cells"
    if kind in ("pdf", "image"):
        return f"{kind}, {f['originalSize']} bytes"
    if kind == "parts":
        return f"{f['count']} PDF pages as images"
    if kind == "file_unchanged":
        return f"{f['filePath']} unchanged"
```